An operations manager at a cosmetics retailer sends her developer a list of adjustments for the back-office agent: turn some systems on or off, tighten the limits on changes, and set a budget for analysis. The developer, working with Anthropic's repository anthropics/commerce-agents, wants to know how many files this touches.

All of these settings belong to one class, `MerchantAgentConfig`, defined in `config.py` of the `merchant_agent` package. It holds the analysis settings and budgets, the `enable_*` system switches, the guardrail limits, approval, `stage_shows_preview` and the grounding lexicons. One such switch is `enable_analysis`, which adds the `run_analysis` tool when it is set. Constructing this config is one of the two things a deployment does, alongside implementing `MerchantBackend`, so the manager's list is handled where the deployment builds that object.